Eleven tools appear in one Claude marketplace listing for e-signature work. Four have `sign_document` in their names: `create_sign_document`, `display_sign_document`, `edit_sign_document`, and `update_sign_document_content`. Two names refer to signers, `get_signers` and `update_signer`. The remaining five are `get_signing_status`, `send_for_signature`, `list_submissions`, `mcp_app_request`, and `search`. All eleven belong to the Jotform Sign plugin for Claude.